**Q: Any SDK code for MCP Server Cards I can look at? We use Python and Go.**

SEP-2127 (created 2026-01-21) lists an experimental implementation for each language. Server Cards are static documents that describe a remote Model Context Protocol server for discovery before connection.

- **Python SDK, python-sdk#2951:** This pull request offers server-side card construction and serving, client-side fetch and validation, and Pydantic models for the `ServerCard` shape. Its tests round-trip the conformance examples.
- **Go SDK, go-sdk#1024:** This one is a server-side reference implementation for constructing and serving cards.

Of the two, only the Python work is described as covering the client side. Both are labeled experimental, and the list reflects the proposal as a historical record.